**Why new spans appear after upgrading the Anthropic Foundry SDK**

An app that registers a global OpenTelemetry tracer provider will find spans from the Anthropic TypeScript Foundry SDK among its exported traces once it upgrades to 0.6.0. Its requests will also carry trace context headers supplied by the global propagator. Both behaviors come from the native OpenTelemetry tracing that version 0.6.0 added to the client on 2026-10-14. A developer who does not want them can set:

```sh
ANTHROPIC_OPEN_TELEMETRY=false
```

The client option `openTelemetry: false` is the other way to turn tracing off.